**No pause after a script fails to start**

If a script never gets started, or the response that launches scripts is cut off, the agent carries on at once. Those two cases are exceptions. Normally, an agent whose response only launched scripts, or used no tool at all, holds until there is something new: output from a script, the end of a script, or an incoming message. A call turning into an MCP Task may release it as well. This is the waiting rule of async tools, a beta feature of Claude Managed Agents.